`onSlashCommand`, `onButtonClick` and `onChannelMessagePosted` are event shortcuts in `@zoom/rivet`, Zoom's Rivet JavaScript package. The Rivet Reference Map in the partner-built Zoom plugin for Claude gives these three names as examples, so they are not presented as a complete list.

```text
onSlashCommand
onButtonClick
onChannelMessagePosted
```

The map places them among the key API shapes, directly after the event subscription pattern `client.webEventConsumer.event(eventName, handler)`.